**Glossary: six terms from the Claude API in Ruby**

**`anthropic` gem.** Anthropic's Ruby SDK and the way a Ruby program calls the Claude API.

**Tool runner.** A helper in the Ruby SDK, reached at `client.beta.messages.tool_runner()`. It is in beta, which the `beta` namespace in the call reflects.

**Agent SDK.** A separate SDK that is not yet available for Ruby. Installing the gem provides the Claude API and the beta tool runner, and does not provide the Agent SDK.

**Content block.** One element of `message.content`, the array that a Claude response carries. The elements need not share a class: a TextBlock, a ThinkingBlock and a ToolUseBlock are among the kinds that can appear in the same array. Only a TextBlock answers `.text`, and any other block raises NoMethodError when the method is called on it.

**Block type.** The value returned by `.type` on a content block. In Ruby it is a Symbol such as `:text` or `:thinking`. A String comparison like `block.type == "text"` is the wrong test. The correct guard, given a response in `message`, looks like this:

```ruby
message.content.each do |block|
  puts block.text if block.type == :text
end
```

**Thinking budget.** The token count `N` in `thinking: { type: "enabled", budget_tokens: N }`, the manual form of extended thinking. It belongs to Claude models older than Opus 4.6 and Sonnet 4.6. Two limits apply: `N` is at least 1024, and `N` is strictly below `max_tokens`. A request with `max_tokens: 16000` can therefore carry a budget of 1024 or 8000, but not 16000 and not 500.